**Our ticketing widget needs two things from every Claude reply: the article it relied on and the text to show the user. One prompt or two?**

One prompt can do it, by pairing two consistency techniques. Retrieval grounding ties Claude's answer to a fixed set of entries. Format specification defines the exact structure of the output. Anthropic's IT support example lists its knowledge base entries first and follows them with this:

```text
When helping users, always check the knowledge base first. Respond in this format:

<response>
  <kb_entry>Knowledge base entry used</kb_entry>
  <answer>Your response</answer>
</response>
```

`<kb_entry>` holds the entry Claude used, and `<answer>` holds the reply itself, which matches the two things your widget needs. The knowledge base keeps the origin of the answers steady while the template keeps their shape steady.